Half of a paint manufacturer's certificate swap went through before the engineer was pulled onto a token leak. The MCP tunnel serves color formulas to Claude Enterprise, and the fingerprint command now prints only the new certificate authority (CA).

That output can be incomplete, because a proxy can use an old CA that the command doesn't print. With the Owner's help, the engineer adds the old fingerprint from the team's records to the list of expected CAs when a CA replacement failed or isn't finished, or a CA was lost, and a proxy might still serve the old server certificate. Proxies on added hosts count.

The reverse case exists as well. If the team went back to the old CA and a proxy, including one on an added host, might still serve a certificate from the new one, the new CA's fingerprint goes on the list.